**Grounding rules in the sample sub-agent prompt**

The sample prompt that Claude Opus 5.5 generated in the Claude Cookbook recipe "Using Haiku as a sub-agent" sets firm limits for each Claude Haiku 5.5 sub-agent. A sub-agent is to extract only what its own document states, without estimating or drawing on outside knowledge. For missing items, the prompt supplies a fixed phrase. The generated wording reads:

> Extract only information stated in your document. Do not estimate or use outside knowledge. If something is missing, write "Not reported in this document."